Zoom meeting records headed for a data warehouse such as BigQuery or Snowflake can carry two added fields. `_ingested_at` holds the current time as an ISO string, and `_source` holds the label `'zoom_api'`.

```javascript
const records = meetings.map(m => ({
  ...m,
  _ingested_at: new Date().toISOString(),
  _source: 'zoom_api'
}));

await bigquery.dataset('zoom').table('meetings').insert(records);
```

The spread `...m` keeps all of a meeting's original fields, and the final line loads the batch into the `meetings` table of the `zoom` dataset. The Zoom plugin for Claude shows this in its Usage Reporting & Analytics guide as the function `exportToDataWarehouse(fromDate, toDate)`.